**Q: Once the MCP server acknowledges my subscription, I can assume I'll get everything I asked for, right?**

That assumption isn't safe. In the Model Context Protocol (MCP) specification version 2026-07-28, the server answers `subscriptions/listen` with a `notifications/subscriptions/acknowledged` message, and the `notifications` field in it shows only the subset of your filter that the server agreed to honor. Types the server doesn't support are simply omitted. Suppose you requested `toolsListChanged` and `promptsListChanged`, and the acknowledgment lists only `toolsListChanged`: the server has not agreed to send prompt-list notifications. A client SHOULD check the acknowledged filter against its request and handle any unsupported types gracefully.